The `<dependency>` element for the Anthropic Java SDK has three children in a Maven project. `groupId` holds `com.anthropic`, `artifactId` holds `anthropic-java`, and `version` holds `3.24.0`. Together they tell Maven to pull in the SDK, which supplies the Java client and the request and response types for the Claude API.

```xml
<dependency>
    <groupId>com.anthropic</groupId>
    <artifactId>anthropic-java</artifactId>
    <version>3.24.0</version>
</dependency>
```